Outside counsel emails a client alert to the deputy general counsel of a manufacturer. It describes a development she hasn't seen in any feed, and she wants to know whether it affects the company's policies.

With the regulatory-legal plugin from Anthropic's claude-for-legal GitHub repository, she can paste it in. The plugin has a manual-entry fallback for items from a legal news service, a newsletter or outside counsel: it diffs the pasted item against her policies and tracks any gaps. No feed subscription is needed for this to work. Claude explains the option during `/regulatory-legal:cold-start-interview` and records in the config that manual entry is enabled. The line in the feed configuration block reads:

```markdown
**Manual entry:** Enabled — paste any regulatory development to trigger diff + gap tracking.
```